**Q: I've run MCP servers for a while and I'm looking at the Manufact plugin in the Claude marketplace. My understanding is that it goes beyond listing servers and has breakdowns by client and by tool. Is that right?**

Yes. The Manufact plugin, which deploys, monitors and manages MCP servers and MCP Apps in Manufact, includes `get_server_client_breakdown` and `get_server_tool_breakdown`. They are two of its six server tools:

```
list_servers
get_server
get_server_domain
list_server_events
get_server_client_breakdown
get_server_tool_breakdown
```

The other four cover the server list, an individual server, a server's domain and server events. Alongside these six, the Manufact plugin also provides a tool named `get_observability_overview`.